After a rebrand, a regional grocery chain's marketing coordinator, Ileana, inherited a folder of exported flyers, social tiles and email headers. Some still carry the old logo, some use the wrong shade of green, and nobody knows which ones lack the required fine print.

Claude Cowork handles this as one task. The setup is a single folder containing three things: the brand-guidelines PDF, the legal sheet listing the required copy, and the asset exports as PNG or JPEG files. Ileana points a Claude Cowork project at that folder and asks for an audit with Claude Opus 5.5. Claude reads the guide and the legal sheet, then checks every asset in the folder against them, looking for problems such as off-brand colors, outdated logos and missing legal copy.